**Does Enterprise analytics live on claude.ai's domain?**

*Since the Analytics API key was made in claude.ai, I assumed requests go there too. Right?*

The key is created in claude.ai, but the requests go to `api.anthropic.com`. Endpoints of the Claude Enterprise Analytics API sit under this base path:

```
https://api.anthropic.com/v1/organizations/analytics/
```

A cURL request to one of them needs two headers. Put the Analytics API key (an Enterprise Admin API key with the `read:analytics` scope) in `x-api-key`, and include `anthropic-version`, which names the API version. The Claude Enterprise Analytics API reference lists the individual endpoints with their parameters, request examples, and response schemas.